Did you log the file IDs that failed during a Compliance API export? Then sending those same IDs again is the fix. Without a record of them, run the chat export a second time and download the files you lack. This advice was published on December 28, 2026 for users who had been hit by a bug, present until December 11, 2026, in which the generated-file download and metadata endpoints answered with the 400 error `Invalid claude_gen_file_id format`.